**A script generates a PDF on my laptop each morning. No hosting, no upload step. Can Claude still cite it?**

Yes: encode the file as base64 and embed it in the request. In Python, read the bytes, encode them and decode the result to a string. Then build a Claude API `document` block with a `base64` source and the `application/pdf` media type:

```python
import base64
import pathlib

pdf_base64 = base64.standard_b64encode(
    pathlib.Path("/path/to/document.pdf").read_bytes()
).decode()

document = {
    "type": "document",
    "source": {
        "type": "base64",
        "media_type": "application/pdf",
        "data": pdf_base64,
    },
    "citations": {"enabled": True},
}
```

Add `document` to a user message's content along with your question. The API extracts the text and chunks it into sentences. Make sure the script produces real text, since a scanned PDF with no extractable text can't be cited.